A backend developer at a software vendor reuses one paging loop for every analytics call she makes to the Claude API. On the daily activity report the loop exits after a single request, and she worries that data is being cut off.

The result is complete. The Get Activity Summaries endpoint (`GET /v1/organizations/analytics/summaries`, in the beta organization analytics API) uses the same `data` / `next_page` envelope as the other analytics list endpoints, but it currently returns the day series in full on one page. `next_page` is therefore always null for now.

The optional `page` parameter takes an opaque cursor from an earlier response's `next_page`, and at present there is never one to send. A loop that stops on a null `next_page` works unchanged. Access requires a Claude Enterprise organization and a `read:analytics` key.